The legal team at a manufacturer wants to link Claude to the system where it tracks requests, and the ticket lands with an IT administrator. She has two questions before she replies: how does the connection reach the data, and whose permissions apply?

For Sandstone, the legal department system, the Claude marketplace listing answers both in a note for IT teams. The Sandstone connector works through the Sandstone API, which uses GraphQL, a query language for APIs. It is limited to the signed-in user's workspace and permissions. A lawyer who connects therefore gives Claude no wider reach than that lawyer's own account has, and two colleagues with different permissions in Sandstone get correspondingly different access through Claude.

For more detail, the administrator can read the technical documentation at https://docs.sandstone.com/mcp.